With one sprint available, an HVAC troubleshooting assistant's team must choose between two bugs that rewrite chat history on Claude Sonnet 5.5. A re-rendered system prompt hits every conversation at turn 2. A photo size cap hits a tenth of them at turn 30.

Under preserved thinking on the Claude API, an edit to already-sent content invalidates every `thinking` block after it, so causes are ranked by turns of reasoning lost. The replay probe, which replays a slice of saved conversations, gives two values per conversation in its summary: the pattern diagnosed at the first break and `distinct_dropped_blocks`. For each cause, the team sums `distinct_dropped_blocks` over the conversations whose first break carried that pattern. A conversation that breaks early loses more blocks than one that breaks late, so the prompt bug goes first and the photo cap waits.